With a Gong access key and secret in hand, a Claude Tag admin needs to know where each goes. The key is pasted into "Claude's access key" and the secret into "Claude's access key secret". The host `api.gong.io` is already filled in as the preset for a third field, "Allowed websites", where the company's own Gong base URL is then added via the Advanced tab. These are the fields of the Gong connect form.